**Q: What would I actually use MCP resources for in an app? Examples, please.**

Here are two practical uses. The first is autocomplete: your application fetches resource data from the MCP (Model Context Protocol) server and uses it to populate the autocomplete options in the UI. The second is context: the application retrieves content from a resource and uses it to augment a prompt with additional context. Both follow from what a resource is, namely the app-controlled primitive, where your application code decides when to fetch the data and how to use it. One use feeds the interface and the other feeds the conversation, which are the two typical destinations for resource data.